# Troubleshooting: a Claude Code session is missing from the agent list or its inbox is unreachable

**Background.** With cross-session messaging (Claude Code v2.1.224 or later on macOS, Linux and WSL 2; v2.1.234 or later on native Windows), local sessions deliver messages to a per-session inbox socket.

**Check how the session was started.** Running with `claude -p` is not the cause, because a `-p` session binds a socket like an interactive one and appears in the listing. Bare mode is a cause: a bare session has no socket, can't receive messages and isn't listed.

**Read the `Peer address` row of `/status`.** A working inbox shows its path there with a `uds:` prefix. Hooks and Bash commands get the path from the `CLAUDE_CODE_MESSAGING_SOCKET` environment variable. When a session starts with messaging on, the variable is exported before any hook runs, `SessionStart` included.

**If the row says `unavailable`.** On macOS and Linux, Claude Code won't create the socket in a directory it can't accept, such as one owned by another user. It falls back to a private per-user directory, `/tmp/cc-socks-<uid>`. When no directory is acceptable, the session runs with no inbox. Claude Code shows a notice, the `Peer address` row gives the reason next to `unavailable`, and the `--debug` log records the full refusal.

**If the inbox exists but a sandboxed Bash command can't connect.** Access from inside the sandbox is governed by its Unix-socket settings. Review `sandbox.network.allowAllUnixSockets` and `sandbox.network.allowUnixSockets`.